Claude does not contact Wolfram Alpha itself in the Claude Cookbook recipe of April 3, 2024. It names a tool and gives an input, and the developer's Python code carries out the request. The code matches the tool name against `"wolfram_alpha"`, reads `tool_input["search_query"]`, and passes it to the HTTP helper `wolfram_alpha_query`. The function that performs this routing is `process_tool_call`.

```python
def process_tool_call(tool_name, tool_input):
    if tool_name == "wolfram_alpha":
        return wolfram_alpha_query(tool_input["search_query"])

tool_result = process_tool_call(tool_name, tool_input)
```